Disenrollment from Access Transparency leaves an organization's transparency log (beta) intact. This log is the append-only, signed record of the organization's Access Transparency events, and nothing in it is deleted when the organization stops using the feature. The Compliance API endpoints under `/v1/compliance/transparency_log/` keep serving it, and they do not switch to `404` for such an organization. Should Access Transparency be enabled again at a later date, the existing log continues.